**Traditional tool calling and the context window**

Traditional tool calling on the Claude API sends every tool result through the model's context window, including the parts that the task doesn't need. The Claude Cookbook tutorial on Programmatic Tool Calling (November 24, 2025) showed the cost with `claude-sonnet-4-6` and a mock expense API. To sum spending by category and compare the totals with budget limits, the model had to ingest all expense line items, potentially 100+ records per employee. Each record carried extensive metadata such as receipt URLs, approval chains and merchant information.